An MCP Task is a way for an MCP server to run a call in a Claude Managed Agents (beta) session with async tools. It can last longer than the usual time limit for an MCP tool, and a call that becomes an MCP Task can stay open for up to 24 hours. The agent can do other work in the meantime. The script that made the call gets the result when the MCP Task ends.